Live project status, SQL queries and data profiling for a Rill business intelligence project depend on a Rill Developer server being up on localhost:9009. Those capabilities come through an MCP (Model Context Protocol) integration with that local server, which requires it to be running. The integration is part of the Rill plugin listed in the Claude marketplace.